A routine in Claude Tag, the second generation of the Claude app in Slack, is a task that Claude carries out on its own. It can be scheduled, or it can be set to run a single time. A daily digest is one example, and a channel watch is another. The earlier Claude in Slack, now retired, did no proactive work of this kind.